**How to connect Subtotal: For Brands and review your retailers**

Subtotal: For Brands is a Claude marketplace plugin for brands that use Subtotal. With it, you can question Claude about the verified retail purchases your customers share with your brand, and you can decide which retailers appear in Subtotal Link. These steps take you from sign-in to a first retailer change.

1. **Check your account.** The plugin requires a Subtotal account, and that account must have an active plan.
2. **Add the plugin.** Use "Add to Claude" on the plugin's marketplace page.
3. **Sign in.** Enter the credentials you use for the Subtotal dashboard.
4. **Choose a team.** Select the team you want to connect. According to the plugin's listing, every answer is scoped to your own team's data and access settings.
5. **Look at your retailers.** Ask Claude which retailers are enabled for your account. The plugin can show them together with their Subtotal Link URLs.
6. **Make a change if you need one.** You can enable a retailer, disable it, or control who sees it in Subtotal Link.

Before step 6, learn the two labels the plugin puts on its tools. A tool that changes your account is marked as a write action. A tool that removes or overwrites something is marked as destructive.